The spec skill, one of seven skills in the SpecSheriff plugin for spec-anchored development, contains the guidelines that say how a project's specification is kept and implemented. SpecSheriff organizes a specification into nodes, and the plugin's Claude marketplace listing says to load the spec skill before writing or changing one of them. That is one of the cases the listing gives for loading it, not the only one.